**I'm new to the Claude API and working in Java. I have a client object, but how do I actually send Claude a question?**

Put the request together with a builder, then hand the finished object to the client. In the Anthropic Java SDK, `MessageCreateParams.builder()` takes the model, the `maxTokens` value and your question, and `client.messages().create(params)` makes the Messages API call and returns a `Message`:

```java
var client = AnthropicOkHttpClient.fromEnv();

var params = MessageCreateParams.builder()
    .model(Model.CLAUDE_OPUS_5_6)
    .maxTokens(1000)
    .addUserMessage("What should I search for to find the latest developments in renewable energy?")
    .build();

Message message = client.messages().create(params);
```

`addUserMessage` accepts a plain string. `Model.CLAUDE_OPUS_5_6` is the Java constant for the model `claude-opus-5-6`. End the chain with `.build()` before passing the parameters along.